Some Claude Code subagents need Bash but should be kept from running certain commands with it. Listing `Bash` in the `tools` field of the subagent's frontmatter grants the tool, yet that field does not filter individual commands. When control at that level is required, add a `PreToolUse` hook with a `Bash` matcher. Its script can inspect each command and block the ones you name, as the `db-reader` example does for common SQL write keywords.